At a game studio, a tools engineer is building an internal approval bot. When a producer signs off on a Slack channel, the bot should switch Claude on there. The engineer worries about the art team's channel, which already has carefully tuned instructions, and plans to back them up and restore them after every approval.

That backup step is unnecessary for this call. The Claude Tag API, which manages Claude's settings in Slack, turns Claude on in an approved channel when you set up the channel with `enabled` set to `true`. In the C# and Go SDKs the field is spelled `Enabled`. A channel that is already set up keeps its other settings, so the art team's instructions survive.

The bot authenticates with an Enterprise Admin API key. The Claude Tag API is in beta and open only to Claude Enterprise organizations.